`Support, Feedback, Complaint` covers both praise and grievances in the few-shot examples (sample tickets with answers) of Anthropic's ticket routing prompt for Claude. Example 2, a note thanking staff for their compassion during a funeral, receives this label with the summary "User leaves a positive review of their experience." Example 9, from a customer whose account access is blocked by website pop-ups, receives it too, summarized as "The user requests help accessing their web account information."